For Claude to interact with external functions and APIs, a developer can extend it with custom tools and functions. The techniques involved include function calling, tool interactions that span several turns, batch tool calling and the use of built-in utilities. Claude Academy's course "Claude on Google Cloud" teaches these in the section named "Tool use with Claude".